**Creating a memory store with a gcloud access token**

The output of `gcloud auth application-default print-access-token` can serve as the bearer token when creating a Claude memory store, a container for agent memories. The project and workspace go in the URL path, and the beta opt-in goes in `anthropic-beta` next to the `anthropic-version` header:

```bash
curl https://claude.googleapis.com/v1/projects/$ANTHROPIC_GOOGLE_CLOUD_PROJECT/locations/global/workspaces/$ANTHROPIC_GOOGLE_CLOUD_WORKSPACE_ID/invoke/v1/memory_stores \
    -H 'Content-Type: application/json' \
    -H 'anthropic-version: 2026-10-21' \
    -H 'anthropic-beta: agent-memory-2026-07-22' \
    -H "Authorization: Bearer $(gcloud auth application-default print-access-token)" \
    -d '{
          "name": "x"
        }'
```

A request shaped this way reaches the beta Create a Memory Store endpoint on Google Cloud (Anthropic managed).